Four properties mark a trustworthy Claude eval runner beyond writing rows incrementally and resuming idempotently. They are a hard wall-clock ceiling per case, jittered backoff on 429 or overloaded errors with retries visible in the data, explicit case-retry semantics that say which attempt lands in the results, and a failure class on every failed attempt. Adding them at the start is cheap, while finding one missing in the middle of a run is expensive.